Daily, monthly or weekly: each row of the spend-limit report in the Anthropic Terraform provider covers one of these periods, recorded as "daily", "monthly" or "weekly" in the row's `period` attribute. That row's effective limit and spend refer to this period. Alongside `period`, a row has `actor`, `amount`, `auto_raise`, `currency`, `period_to_date_spend`, `scope`, `source` and `spend_limit_id`, all read-only. The rows form the `items` list of the `anthropic_effective_spend_limits` data source.

```hcl
data "anthropic_effective_spend_limits" "report" {}

output "weekly_rows" {
  value = [for r in data.anthropic_effective_spend_limits.report.items : r if r.period == "weekly"]
}
```